**Q: Our coding agent searches the repo using voyage-code-3. That's still Voyage AI's newest model for code, right?**

It has been succeeded. `voyage-code-4` is Voyage AI's latest-generation embedding model for code, optimized for code retrieval and for agentic coding applications like yours. `voyage-code-3` is now listed as its previous generation.

The two match on published limits: both have a 32,000-token context length, and both produce 1024-dimension vectors by default, with 256, 512, and 2048 as alternatives. Since `voyage-code-4` is a text embedding model, you call it with `embed()` in the `voyageai` Python package:

```python
import voyageai

vo = voyageai.Client()
snippets = ["def add(a, b):\n    return a + b"]
result = vo.embed(snippets, model="voyage-code-4", input_type="document")
```

The lifecycle status of `voyage-code-3` is published on MongoDB's page "Model deprecations, lifecycle states, and support."